A typed data model for the logins Claude uses crashes at a seafood exporter: the developer marked every authentication field as mandatory, and records read back from Anthropic are missing some.

The gaps are intentional. Responses from the Claude Tag API (beta, for Claude Enterprise organizations only) drop every secret field from a Bundle credential's `auth` object. The omitted fields include:

- for `bearer`, each header's `value`
- for `basic`, `username` as well as `password`
- for `gcp_service_account_key`, the `key`

Fields that aren't secret do come back, such as a header's `name` or a Google credential's `scope` and `subject`. The fix is a separate response model without the secret fields. `username` deserves attention, because it counts as secret just as the password does and is never returned.